**Bad setting on a fallback model: silent downgrade or hard error?**

*I've seen both on the Claude API and can't work out the pattern.*

Both happen in the server-side fallback beta. If a fallback answer ignored your effort or thinking setting, start by setting that field on the `fallbacks` entry. A value that the fallback model doesn't support falls to that model's default, and no error tells you.

The hard failure comes when the request, with the entry's settings applied, isn't valid for that model. That is a 400 `invalid_request_error`:

```text
the effective fallback request for '{entry}' is invalid with `fallbacks[].{field}` overridden: {reason}
```

Here `{field}` names the override at fault, and `{reason}` says how to change it.